**New to this: who owns data retention and usage measurement choices for Claude Enterprise, and what do I bring them?**

Measurement and retention together form the Visibility decision. It involves you, as the holder of the Owner role, and those who answer for data risk. That could be security, legal or compliance, wherever the responsibility lives in your company.

They need three things from you: the available options, your recommendation, and what each option costs to change. Visibility is one of the two Claude Enterprise rollout decisions, along with Spend, that usually land with someone other than the Owner, so expect the data risk owner to be the one who decides.